**We never set `remoteFileDownloads`. How does Claude Desktop decide whether to restrict downloads?**

With the key unset or empty, Claude Desktop applies `limited` if it finds a sign of an administrator or can't check for one. The signs are:

- A Claude Desktop profile or policy in a managed location, even per-user, whatever keys it holds
- Configuration from a bootstrap server or the Enterprise Admin Console
- A file, profile, or policy in one of Claude Code's policy locations on the device
- A `SOFTWARE\Policies\Claude` or `SOFTWARE\Policies\ClaudeCode` registry key in `HKLM` or `HKCU`, or the directory for Claude Code's `managed-settings.json`, even when empty

Server-managed settings don't count, nor do managed settings on the SSH host or in the WSL distribution. MDM enrollment alone doesn't count either.